**Code review: pass-rate loop for a Claude summarization eval**

The Python code under review comes from the Claude Cookbook guide "Summarization with Claude" (August 7, 2024). It works on a DataFrame `df` read from `data/results.csv` with `pd.read_csv`, after PASS/FAIL labels and scores have been extracted into `_result` and `_score` columns.

```python
models = ["3.5 Sonnet", "3.0 Haiku"]
prompts = ["basic_summarize", "guided_legal_summary", "summarize_long_document"]
results = []
for model in models:
    for prompt in prompts:
        col = f"[{model}] prompts.py:{prompt}_result"
        if col in df.columns:
            pass_rate = (df[col] == "PASS").mean()
            results.append({"Model": model, "Prompt": prompt, "Pass Rate": pass_rate})
```

**Input.** The checked-in CSV is a recorded run of Promptfoo, an open source LLM evaluation toolkit, on the older models Claude 3.5 Sonnet and Claude 3 Haiku. Charts drawn from it describe those two models.

**Coverage.** The `prompts` list names the three summarization prompts from `prompts.py` that the eval compares, so two models and three prompts give six pairs.

**Metric.** Comparing the column with `"PASS"` produces booleans, and their mean is the pass rate for that pair.

**Reporting.** The guide plots these rates as a grouped bar chart. Scores are handled separately, through a seaborn box plot of their distributions and a `describe()` table.

**Interpretation.** In the recorded run, Claude 3.5 Sonnet performed best, with a 66% pass rate over all evals and 3 of 45 tests failed. A reader comparing those two numbers should know the counting rule: one failed test marks the prompt as a fail.